When the question is whether a single `anthropic_access` or `cmek_preserve` event was committed to your organization's Access Transparency log, the answer starts from the event's position. That position is a whole number, and zero is the lowest accepted value. Send it as the mandatory `leaf_index` query parameter on a `GET` request to `/v1/compliance/transparency_log/inclusion` in the Compliance API. A string `organization_id` may accompany it but is not required. The transparency log is a beta feature.